Suppose the AI security server behind a Claude Enterprise organization's Inference hooks answers with a redirect or an error status, replies too late, is unreachable, or sends a body too large or malformed to parse. None of those outcomes is read as a deny verdict. Whether the request or file gets blocked or proceeds without inspection depends on how the organization configured failure handling. Inference hooks group all of these cases under one term: webhook failure.